`custom_tool_use_id` links a tool's output to the call that requested it in Claude Managed Agents (beta). It belongs to the `user.custom_tool_result` event, and its value is `event.id` from the `agent.custom_tool_use` event being answered. The developer supplies the function that runs the tool and returns text, here `call_tool`. For a call whose `evaluated_permission` is `allow`, the Python SDK code is:

```python
result = call_tool(event.name, event.input)
client.beta.sessions.events.send(
    session.id,
    events=[{
        "type": "user.custom_tool_result",
        "custom_tool_use_id": event.id,
        "content": [{"type": "text", "text": result}],
    }],
)
```

The server can refuse this send with a 400 if it has already archived the call's thread.